**What `budget_tokens` is for in the Claude API**

A fixed token allowance for Claude's reasoning, supplied with every request as `budget_tokens`, belongs to the manual mode named extended thinking. That reasoning takes place in thinking blocks, which come before the written answer. A developer who would rather have Claude judge each request, including whether any thinking is needed, chooses adaptive thinking. Getting an answer with no up-front thinking is a third option on Claude Platform, called turning off thinking, but only certain models allow it.